The expiry date on a Claude Enterprise MCP tunnel install's server certificate serves as the health indicator for daily renewal (setup token or your own CA options). Working renewal keeps it about 30 days away or more. A date that is closer, or already past, means the certificate didn't renew or has expired. A later date proves nothing yet, since renewal acts only at 30 days or less, so check again when that date is under 30 days away.